Before a data scientist can test cost changes to his agent, he needs records for it to look up, and standing up a copy of the production database would take his small team a week.

The Python notebook in the Claude Cookbook guide "Cost Optimization on the Claude API" avoids that work. It mocks a real production backend without the underlying infrastructure by loading synthetic data from CSV files in its `assets/` directory: `claims.csv`, `repair_parts.csv`, `damage_photos.csv` and `prior_claims.csv`. Each is read with `csv.DictReader`, and the data serves as environment context for its example agent, a claims adjuster for the fictional Acme Insurance.

```python
import csv

with open("assets/claims.csv") as f:
    CLAIMS = {r["id"]: r for r in csv.DictReader(f)}
with open("assets/repair_parts.csv") as f:
    PARTS = list(csv.DictReader(f))
```

Photos are grouped by `claim_id` and prior claims by `policyholder_id`. He can mock his own records with files in the same way.